**Are Claude's connectors read-only?**

*My understanding is that linking an app to Claude only lets it look things up. It can't change anything, right?*

That's not quite correct. Connectors, the links between Claude and your outside tools, can support both reading and acting. From inside a conversation, Claude can search your files, retrieve documents and analyze data, and it can also create new content, update records and execute tasks across the applications you've connected.

Two things decide how far this goes: the particular connector and the permissions you granted it. Claude can take actions in a tool only where that connector allows it, so don't assume every connected service accepts changes. Review the permissions Claude requests when you connect a service, since you may be allowing it to modify data as well as read it.